**The `betas` argument of `anthropic_beta_organization_webhook`**

`betas` is an optional argument, of type List of String, on the `anthropic_beta_organization_webhook` data source in the public beta Anthropic Terraform provider. It lists values to send in the `anthropic-beta` header. Those values come in addition to the provider's own `betas` and to one value that the data source always sends:

```
webhooks-2026-10-07
```